**The same three leaflets for every question**

A camera-rental shop's assistant was set up with three product leaflets chosen at launch, and they accompany every customer message to Claude. Questions about any other lens get thin answers.

Retrieval augmented generation (RAG) chooses the material later. In RAG, a language model is paired with an external knowledge base, and data is fetched from it at runtime, when a query is sent to the model. The order is fixed:

1. Use the customer's prompt to retrieve relevant information from the knowledge base.
2. Pass that information to the model together with the original query.
3. The model uses it to guide the output it generates.

A question about a macro lens thus arrives with the macro lens leaflet. Results still depend on the quality and relevance of the knowledge base and of what gets retrieved.